Consecutive `system` messages in the `messages` array are evaluated as a group by the Claude Messages API. This matters for an effort-only message, which has empty `content` and sets just `output_config.effort` (per-message effort, in beta). Alone, it can follow any turn. Beside a system message that carries `text`, `tool_addition`, or `tool_removal` blocks, it falls under the content rule. The group must then directly follow a `user` turn or an `assistant` turn ending in a server tool result, and must end `messages` or precede an `assistant` turn. Other positions return a 400 error.